Seeing the traffic between a Rust program and the Claude API takes two steps with the beta Anthropic Rust SDK. First, add a log subscriber in your code, for instance with this call:

```rust
tracing_subscriber::fmt::init();
```

Second, launch the program with `RUST_LOG=anthropic=debug`. With both in place, each request and each response shows up in the logs. The subscriber is part of the recipe because the SDK does its logging through the `tracing` crate.